"No silent supplement" is a rule in the `deposition-prep` skill of Anthropic's claude-for-legal litigation-legal plugin. It applies when the configured legal research tool (Westlaw, CourtListener, Trellis, Descrybe or a firm platform) returns few or no results for the forum's deposition rules or a cite needed for impeachment. Claude is told to report what was found and stop, not to fill the gap from web search or model knowledge without asking. It offers four options: broaden the query, try another tool, search the web with results tagged `[web search — verify]`, or leave the `[UNCERTAIN]` marker and stop.